# Questions about unfinished text in Resumable Messages

Resumable Messages (beta header `resumption-2026-10-08`) let one assistant turn on the Claude API span several requests. A response that pauses can return a resumption token, which a later request sends back to continue the turn. These questions cover output that is cut off inside a content block.

**Why is `content` empty when the model clearly wrote something?**
A block that is still open when the response stops is left out of `content`. If no block of that response finished, `content` can be empty.

**Can the user still see those words?**
Yes, unless `stop_reason` is `refusal`. When the last response of a turn stops inside a block, the app can read the partial output from `incomplete_content` or from the stream events of that block. Items in `incomplete_content` are informational and must not be sent back in `messages`.

**Why does the resumed stream repeat the start of the paragraph?**
A resuming request streams the incomplete block again from its beginning and flags the repeated output with `replayed: true`. The app skips what the user has already seen, but only on screen. The block itself is assembled from every delta, replayed ones included.

**Does every cut-off response come with a token?**
No. Some requests pause at fewer points, for example those that use a strict tool or an output format. Such a request can stop without a resumption token.

**Is the partial text worth storing?**
It is, because the turn may have to be continued without a token. A token also expires after 24 hours. Alongside the incomplete text, an app that plans to resume later keeps the request, the complete blocks, the last token, and the latest `container` ID if a response returned one.